Six leading characters call for special handling when a chart cell is written in Anthropic's litigation-legal plugin: a tab, a carriage return, `=`, `+`, `-` and `@`. If a cell value begins with any of them, Claude is instructed to neutralize it with an apostrophe prefix, and to do so before the value is written. This step is called apostrophe-prefix neutralization, and it sits in the mapping step of the `/claim-chart` skill.